To learn where a portfolio's risk comes from, a financial advisor may want it broken down by holdings, asset classes, sectors, and factors. A wider review might cover asset allocation, exposures, expenses, risk factors, and concentration. Both kinds of analysis are listed as capabilities of a Claude marketplace connector on claude.com, and the connector's name is BlackRock Advisor Center.